**Can one apply switch off deletion protection and remove an Anthropic workspace? I'd rather not open two pull requests.**

You need two steps. The Anthropic Terraform provider reads `deletion_protection` from state, so a single apply can't both turn it off and destroy the resource. Apply the change to the setting first:

```hcl
resource "anthropic_workspace" "old" {
  # existing arguments unchanged
  deletion_protection = false
}
```

Once state records `false`, delete the block and apply again, or run `terraform destroy`.

Skipping ahead and deleting the block doesn't get around it. Because the value lives in state, protection still holds after the resource block is gone, and the plan fails with nothing destroyed. Terraform's own `lifecycle { prevent_destroy = true }` differs here, as it doesn't keep protecting a resource once the block is deleted.